A shared config file at a vending-machine operator lists candidate models for a restocking agent: Claude Fable 5.2, Claude Mythos 5.2, Claude Sonnet 5.5 and Claude Opus 4.5. The company uses Claude Platform on AWS and wants the agent to reconsider its route after each stock reading.

The relevant feature is interleaved thinking, or reasoning between tool calls. Claude Platform on AWS offers it in the Messages API and Managed Agents for the same Fable, Opus, Sonnet and Haiku models as the Claude API, so Claude Fable 5.2 and Claude Sonnet 5.5 work in either product.

Claude Mythos 5.2 comes off the list, since no Mythos model is listed there for this feature. Claude Opus 4.5, like Claude Haiku 4.5, appears only as a Messages API beta; it needs the deprecated extended thinking and the `interleaved-thinking-2025-05-14` header.